Guests at a boutique hotel scan a code in their room and type requests, which the backend hands unchanged to an agent that can alter reservations through the property system's MCP server. The developer assumed the server would know a guest from the hotel. In Claude Managed Agents (beta), under the `auto` permission policy, it treats whatever arrives in `user.message` events as the application's own intent, including untrusted text relayed from an end user. A guest's sentence can therefore lead the server to allow a call.

The fix is to list the tools a guest should never trigger without staff review and give them `always_ask`, so each call waits for approval. For the whole MCP toolset, in Python:

```python
{
    "type": "mcp_toolset",
    "mcp_server_name": "reservations",
    "default_config": {"permission_policy": {"type": "always_ask"}},
}
```

The `mcp_server_name` has to match a server's `name` in `mcp_servers`.